**How do I filter Claude usage to one API key plus the requests that had no key at all?**

Add an empty entry to the `api_key_ids[]` filter. In the Usage and Cost Analytics API (beta), `api_key_ids[]=` with nothing after the equals sign brings in usage that has no API key. Values inside one filter combine with OR, so this query string fragment matches the named key or no key:

```text
api_key_ids[]=apikey_01Rj2N8SVvo6BePZj99NhmiT&api_key_ids[]=
```

Keyless usage has `api_key_id: null` and includes requests from the Claude Console and requests made with a Workload Identity Federation token. The `api_key_id` dimension applies only to Claude Console organizations.